A startup's sole developer is wrapping an inventory system as a Model Context Protocol (MCP) server. Most of her tool schemas are new, but two were copied from an older project written for JSON Schema draft-07, and she publishes them all unlabeled.

SEP-1613, created on 2025-10-06, places two duties on servers. They MUST generate schemas that conform to JSON Schema 2020-12 by default, and they MUST add an explicit `$schema` field whenever a schema uses some other dialect, meaning another version. Her new schemas can stay unlabeled as long as they follow 2020-12. If she keeps the two copied schemas in draft-07, each needs this line:

```json
"$schema": "http://json-schema.org/draft-07/schema#"
```

Without it, they would be read as 2020-12. The SEP is a historical record, so the current MCP specification has the final word on server requirements.